An MCP client identified by an HTTPS metadata URL may want to authenticate itself, for example when it sends requests to the token endpoint. The Model Context Protocol (MCP) specification (2026-07-28) permits this as an optional, MAY-level choice for clients using Client ID Metadata Documents, given appropriate JWKS configuration as Section 6.2 of the Client ID Metadata Document draft describes. The method it names for this purpose is `private_key_jwt`.